**Keeping managed Linux settings out of users' reach in Claude Desktop on 3P**

Claude Desktop on third-party (3P) trusts its Linux managed file only if the configured user has no way to change it. Root must own both the file and its parent directory, neither may be a symlink, and neither may be writable by group or world. The configured users still need read access to the file. These conditions apply to the directory `/etc/claude-desktop` and to the regular file inside it, `managed-settings.json`.